Tomás, a packaging engineer, is comparing five enclosure concepts, and one breaks a dimensional limit. He wants reviewers to see that it was considered, yet he does not want it ranked beside the usable ones.

The trade-study-report skill in Claude for Manufacturing tells Claude to keep two lists separate throughout the study. The ranked comparison holds only options that meet every hard requirement. The constraint compliance summary holds every disqualified option, with the specific requirement it violated named plainly, and such an option is never tucked into the bottom of the ranking as a low score. The skill's sample wording shows how an entry reads:

> "Option D is excluded from the ranking: it exceeds the 400mm envelope constraint at 412mm. This is disqualifying, not a scoring penalty — see the constraint compliance summary."

The separation keeps a disqualified concept from winning on weighted total.